Two colleagues hesitate before delegating. A technical writer has a sprawling documentation overhaul and fears Claude will start down the wrong path. A researcher wonders why trial users drop off but cannot yet define what she wants delivered.

Claude Tag handles both, with differently written requests. For a big, complex task that needs planning, the writer asks Claude to propose an outline of its plan, so the two of them agree on an approach before work begins.

For exploratory or ambiguous work, the researcher says plainly that it is exploratory. She gives Claude the question and explains why it matters, then leaves room for Claude to suggest a few directions before deciding how to carry it out.